The desktop services lead for a city government already runs staff devices through Microsoft's device management tool and has no wish to abandon that setup. He is evaluating a second product and asks whether the two can manage the same devices together. Tanium Cloud, an endpoint security and management product in the Claude Marketplace, supports Microsoft Intune co-management, in which devices are managed jointly by Tanium Cloud and Microsoft Intune. Its listing gives the purpose of this support as "unified, real-time device management across your estate," where the estate is the organization's whole collection of devices. The answer for the desktop lead is that Intune co-management is one of the capabilities listed for Tanium Cloud, and the listing describes the management that results as both unified and real-time.